**Claude asked for several desktop actions at once. Do I send one message back per action, or one summary for the lot?**

Neither. Send one `user` message that contains a separate `tool_result` block for every `tool_use` block Claude returned. With the computer use toolset (`computer_toolset_20260801`) on the Claude Messages API, each result is tied to its call by `tool_use_id`, which repeats the call's `id`. For a click followed by typing, the reply looks like this:

```json
{
  "role": "user",
  "content": [
    {
      "type": "tool_result",
      "tool_use_id": "toolu_01HqCF3nJ4Vzr8sTkPZ2wxYA",
      "toolset_name": "computer",
      "content": [{ "type": "text", "text": "OK" }]
    },
    {
      "type": "tool_result",
      "tool_use_id": "toolu_01Ppr3sZ3TnE9m6VUu4RyH2K",
      "toolset_name": "computer",
      "content": [{ "type": "text", "text": "OK" }]
    }
  ]
}
```

All results for the turn go together in that next message, so three calls mean three result blocks.